After Claude declines one message in a DIY electronics help chat, the developer's plan is to append the user's next question and move along. The chat runs on a message thread, a beta Messages API feature (header `message-threads-2026-08-12`) in which each continue request sends only new messages and points at the previous response's `id`.

When a response ends with `stop_reason: "refusal"`, don't continue that thread. A thread is append-only, so the turn that led to the refusal can't be edited out of it. Start a new thread instead: take your own copy of the conversation, leave out or rephrase the turn that caused the refusal, and send the result with `system`, `tools` and `"thread": {"type": "create"}`. Subsequent turns continue from the new response's `id`.

If you use the SDK's thread helper, it handles this case itself. Hand-written loops need their own check on `stop_reason`.